Ola's Claude agent will spend hours moving a large codebase to a new version of a library. She has told it to leave the payments folder alone, and she wants to know what her code will receive when the agent writes that rule down.

With the Claude API's memory tool, which keeps notes in files outside the conversation, the response ends with a `tool_use` block, which is Claude's request to use a tool:

```json
{
  "type": "tool_use",
  "id": "toolu_01C4D5E6F7G8H9I0J1K2L3M4",
  "name": "memory",
  "input": {
    "command": "create",
    "path": "/memories/rules.md",
    "file_text": "Leave the payments folder alone. Another team owns it.\n"
  }
}
```

The `name` is `memory`, and `input` holds the `command`, the note's `path` and the `file_text` to store. Nothing has been saved yet. Ola's code must check the path, write the text and send the result back to Claude.